Priya maintains a small web app with two friends and is tired of typing four or five git commands every time a fix is ready for review. She wants one shortcut that takes her from edited files to an open pull request, and she wants to read its definition before trusting it.

The shortcut is `/commit-push-pr`, a slash command in the Commit Commands plugin (`commit-commands`). The plugin lives in Anthropic's GitHub repository anthropics/claude-plugins-official, and the command is defined in this file:

```
plugins/commit-commands/commands/commit-push-pr.md
```

The frontmatter, the metadata block at the top of that Markdown file, gives the command a short description: "Commit, push, and open a PR". The plugin's README presents it as a complete workflow command that commits, pushes and creates a pull request in one step, which matches what Priya wanted.